**Historical logs are the wrong base for an eval estimate**

A team with months of logs from its Claude application may be tempted to survey them to price an upcoming eval. Those logs are not the basis to use. The projection should come from the eval itself: execute a small batch of cases, take the `usage` that the batch reports, and scale it by multiplication to the whole set. That small, measured batch is the pilot.